Anthropic's guide "Zero Trust for AI Agents" condenses Zero Trust, as applied to agents, into three actions. The first is to verify every action that an agent takes. The second is to grant only the minimum permissions that are necessary. The third is to contain the damage when a compromise occurs. The guide offers this approach as the way to address threats to agents, which it describes as different from those of traditional IT.